**Validating `requestState` on an MCP server**

`requestState`, the opaque state string that a client echoes when retrying a request, is subject to mandatory validation under Model Context Protocol proposal SEP-2322 (created 2026-02-03, Final). If a request contains the field, the server MUST always validate the state, since the client is an untrusted intermediary. Plaintext state has an explicit rule as well: the server MUST treat the decoded values as untrusted input and validate them the same way it would validate any client-supplied data.